Under progressive disclosure, the `claude-api` Agent Skill never places its whole documentation set in Claude's context at once. Claude loads only what is relevant, and three factors determine that selection:

1. The project's programming language.
2. The surface, either the Messages API or Claude Managed Agents (beta).
3. The specific task, such as tool use, streaming, or batches.

The purpose is to keep context efficient.